**Giving Claude a way to pause for a slow tool**

An agent whose custom tools take minutes needs Claude to be able to hold off until a result arrives. On a Claude API model that supports async tools, this takes one more object in `tools`, the wait tool. Two of its values never vary: the type string `wait_20261101` and the name `wait`. A developer may leave out or add `max_wait_seconds` and `cache_control`, the latter behaving the same here as on other tools. This JSON entry includes a wait limit:

```json
{ "type": "wait_20261101", "name": "wait", "max_wait_seconds": 600 }
```